**Picking tools at the moment they're needed**

*Small team, first agent on the Claude API. We wrote helpers for invoices, shipping, inventory, returns and so on. A typical chat touches one or two of them. Does Claude Platform have anything built for bringing a helper in only when the chat calls for it?*

It does: the tool search tool. Its role is to discover tools and load them on demand, which matches the pattern you're describing. "On demand" means that a tool is found and brought in when it's needed. A conversation about a late parcel is the sort of moment where your shipping helper would be discovered and loaded. Whenever the requirement reads "find the right tool, then load it when needed," choose tool search.